Listing sessions with Anthropic's TypeScript SDK produces a `BetaManagedAgentsSessionsBidirectionalPageCursor`, while creating, fetching or updating one session produces a `BetaManagedAgentsSession`. An update travels as a POST to the session's own path, which a GET also uses for fetching. These beta calls are `list`, `create`, `retrieve` and `update` on `client.beta.sessions`.

```ts
// GET /v1/sessions
client.beta.sessions.list({ ...params })
// POST /v1/sessions
client.beta.sessions.create({ ...params })
// GET /v1/sessions/{session_id}
client.beta.sessions.retrieve(sessionID, { ...params })
// POST /v1/sessions/{session_id}
client.beta.sessions.update(sessionID, { ...params })
```